**We have three claude.ai orgs and two Console orgs. Does each need its own SSO setup, and can I enumerate them all at once?**

If they are linked under one Claude Enterprise parent organization, SSO isn't per organization. A parent can hold many linked claude.ai and Claude Console organizations, for example one for production and another for staging, and they share identity, SSO, and SCIM.

Four things stay separate in each organization: billing, members, projects, and API keys.

For enumeration, the Compliance API can list the linked organizations with a single key, so you don't need one key per organization to see them all.